**An agent that remembers and runs on a timer**

Consider a weekly digest agent that keeps notes between runs and is moving to self-hosted Claude Managed Agents. Its timing isn't guaranteed, since a run may come late or be skipped, and there are added limits on what it can use. Its notes rely on your workers, which handle the sync and need the same preparation as in self-hosted sandboxes. The two features to check are scheduled deployments and memory stores.